Bulk Photo & Video Upload for Etsy is a plugin listed in the Claude marketplace, found under claude.com/marketplace/plugins. Its job is to take photos and videos stored in a folder and upload them to many Etsy listings. Beyond uploading, the plugin can set which image serves as a listing's main photo and can write alt text, the text description attached to an image.